The side panel in Claude is an area next to the conversation, on the web and in Claude Desktop, that can show an MCP App view (one rendered instance of the app's UI) while the conversation stays visible. By default it opens at about half the width of the chat area. Its minimum width is about 320 pixels. Design views for both of these widths. The side panel isn't available in every organization or conversation.